**Getting a 400 when archiving a federation issuer**

*Archive call on a WIF issuer returns 400. Token has `org:admin`, ID is right. Why?*

Check whether a federation rule still points at that issuer. The Claude API's beta Archive Federation Issuer endpoint, `POST /v1/organizations/federation_issuers/{federation_issuer_id}/archive`, rejects the request with HTTP 400 if any live federation rule references the issuer. Live means non-archived, and a single such rule is enough to block the call. The issuer is the external OIDC identity provider that your organization registered for workload identity federation (WIF). Archive the rules that reference it, or recreate them against another issuer, and send the request again once no live rule references it.